**Which beta value a tunnel request needs**

Any request to the Claude API's Tunnels API, such as fetching an MCP tunnel with Get Tunnel, must name a specific beta value in its headers. The Tunnels API is in research preview and subject to change with no deprecation period. The value it requires is `mcp-tunnels-2026-06-22`, sent in the `anthropic-beta` header, as on the third line here:

```bash
curl https://api.anthropic.com/v1/tunnels/$TUNNEL_ID \
    -H 'anthropic-version: 2026-10-21' \
    -H 'anthropic-beta: mcp-tunnels-2026-06-22' \
    -H "Authorization: Bearer $ANTHROPIC_API_KEY"
```